Saving one candidate's responses as the expected answers looks like a quick way to fill out a test set for a head-to-head comparison of Claude models. It spoils the result. Once scoring depends on matching those saved responses, credit goes to whichever system sounds most like their author, and correctness is no longer what is measured. For that reason, an eval deciding between model A and model B must never take its gold (reference) answers from model A's outputs.